# Study cards: keeping or losing Claude's reasoning in a message thread

These cards cover message threads, the beta Messages API feature on Claude Platform that stores a conversation briefly. A create request starts a thread, and continue requests add new messages to it.

**Front:** You want shorter replies from now on. Does lowering `max_tokens` require a new thread?
**Back:** No. `max_tokens`, `stop_sequences`, `stream`, `metadata` and `service_tier` can vary from turn to turn. So can any field outside the create-only and fixed groups, with `fallbacks` as a special edge case.

**Front:** You would rather rewrite `system` to say "be brief". What does that take?
**Back:** A new thread. `system` and `tools` are read only from a create request, so you send the full conversation again with the new text.

**Front:** What happens to the `thinking` and `redacted_thinking` blocks in that resent conversation?
**Back:** On nine models the change to `system` or `tools` makes them invalid, and the create request can fail with a 400.

**Front:** Name the nine models.
**Back:** Claude Haiku 5.5; Claude Sonnet 5.5 and Claude Sonnet 5.6; Claude Opus 5.5 and Claude Opus 5.6; Claude Mythos 5.1 and Claude Mythos 5.2; Claude Fable 5.1 and Claude Fable 5.2.

**Front:** How do you avoid the 400 on Claude Sonnet 5.6?
**Back:** Leave every block of both types out of the conversation you send, `redacted_thinking` as well as `thinking`.

**Front:** What do you give up?
**Back:** Claude Sonnet 5.6 replies without the reasoning from those earlier turns. The same tradeoff applies to the other eight models.